**Enrolled directly and also imported: which event decides?**

Suppose Marco enrolls in a course on Claude Academy while signed in to your organization, and later brings the same course over from Skilljar, the former course site. The enrollment came first, so it counts toward your organization. Had the import come first, the deciding sign-in would be the one from the first time he brought any courses over, whether organization or personal account. When one of those imported courses counts toward your organization, later Skilljar courses can as well. This rule determines what the Admin API's `GET /v1/organizations/academy/enrollments` lists.